The head of a materials testing group also manages her company's Claude account. Several analysts have asked for help converting instrument exports into a common format, and she would rather set it up for the organization than walk each person through it.

Because she is an Organization Owner on a Claude Team or Enterprise plan, she can add the Instrument Data to Allotrope skill at the organization level in Claude.ai. The skill converts raw instrument files into Allotrope Simple Model (ASM) JSON or flattened 2D CSVs. She downloads the ZIP for `instrument-data-to-allotrope` and confirms in Organization settings, by searching for "Skills" and clicking the first result, that skills and code execution are both switched on. Then she opens her organization's skills and plugins, selects the add button at the top, and uploads the skill's ZIP file.